A language tutoring app opens every Claude Messages API prompt with a line giving the learner's current streak count, followed by a long, fixed grammar guide marked for reuse. Whenever the streak changes, the whole guide gets processed again, although its text is untouched.

The cause is how Claude prompt caching identifies an entry. At a breakpoint, meaning a block with `cache_control`, the system stores a hash of the prefix. That hash is cumulative: it spans every block from the start of the prompt through the breakpoint block itself. An edit to the marked block, or to any block ahead of it, yields a different hash on the next request. The streak line sits ahead of the guide, so a new number alters the guide's hash.

The fix is to reorder the prompt. Put the grammar guide first with `cache_control` on its last block, and send the streak count after it.